# Pairing session: getting a CloudFormation deploy for EFS storage to pass

Two engineers are connecting an Amazon S3 bucket as customer-owned storage for Enterprise Frontier Safeguards (EFS), which is in beta. The Claude Console's **Connect storage** dialog supplies their setup file and deploy command.

**Dana:** It stopped immediately with an error about `Fn::Select`. I renamed the stack to fit our convention.

**Luis:** That error means the stack's name and `RoleDigest` don't match. Nothing changed in the account, so run the dialog's command exactly as shown. It would be different if you were updating an existing stack with another name. Then you'd keep that stack as it is and contact our Anthropic account team.

**Dana:** It got further and failed again. I'll add `--debug`.

**Luis:** Don't add that flag to any command, because debug output can include your AWS session token. The **Create in AWS** step shows two read-only commands below the deploy command. Run those, or open the stack's **Events** tab in the AWS CloudFormation console. If the reason is still unclear, all of the output goes to the account team.

**Dana:** The events say the bucket name is taken.

**Luis:** Then delete the failed stack and also the storage destination, which is the bucket's entry in the Claude Console. Connect a new storage destination under another bucket name.

**Dana:** Deployed. Now **Test setup** says that Anthropic couldn't run the test.

**Luis:** Run it again in a few minutes. If the same message keeps appearing, we tell the account team.